Claude Tag Bundles received new support in two December 2026 versions of the Anthropic Go SDK (anthropic-sdk-go). Version 2.22.0, released on 2026-12-14, added read-only repositories to them. Version 2.27.0, released on 2026-12-22, made it possible to create and rename Claude Tag Bundles and added support for their credentials and domains.